`--max_memory` is the option that the sarek reference in Anthropic's Bio-Research plugin recommends for out-of-memory errors in nf-core/sarek, a variant-calling pipeline documented there at version 3.7.1. For whole-genome sequencing (WGS) data the suggested value is 128 GB, written in single quotes with a dot between the number and the unit:

```bash
--max_memory '128.GB'
```